Claude Opus, Sonnet, and Haiku rate limit rows on the Claude API all have identical token limits within a usage tier. The rows are Opus 5.6/5.5, Opus 5, Opus 4.x (4.8, 4.7, 4.6, 4.5), Sonnet 5.6/5.5, Sonnet 5, Sonnet 4.6, Haiku 5.5, and Haiku 4.5. Each row gets its own allowance of these amounts:

| Usage tier | Input tokens per minute (ITPM) | Output tokens per minute (OTPM) |
| --- | --- | --- |
| Start | 2,000,000 | 400,000 |
| Build | 5,000,000 | 1,000,000 |
| Scale | 10,000,000 | 2,000,000 |